Backoff code written for OpenAI often reads the remaining capacity, the reset values and the retry hint from response headers. Those lookups carry over when the OpenAI SDK calls the Claude API through Anthropic's compatibility layer. Remaining capacity is in `x-ratelimit-remaining-requests` and `x-ratelimit-remaining-tokens`, the reset values are in `x-ratelimit-reset-requests` and `x-ratelimit-reset-tokens`, and the retry hint is in `retry-after`. Each of these five headers has full support.